**Q: I send several messages into one session with the Claude Agent SDK for TypeScript. How can I follow what happened to each of them individually?**

Follow the `command_lifecycle` frames. Version 0.3.206 of the TypeScript SDK added them to stream-json and SDK sessions, where they report the state of each uuid-stamped message as `queued`, `started`, `completed`, `cancelled` or `discarded`. The reporting applies to messages that carry a uuid. That release also stopped zero-API results from reporting a stale `duration_api_ms`. If you switch on the state, allow for one more value: 0.3.238 added `refused`, for a cross-session peer message that the session's receive-side policy declines.